Temper is a constrained framework built by Datadog. According to the description of Datadog's Code with Claude session, Temper produces secure, reusable tools that compound across sessions and teams. The description contrasts this with what had happened at Datadog as AI coding sessions grew more ambitious, when the tools those sessions produced sprawled into unmaintainable one-offs.